**Q: We have a lot of groups. Can I enable SCIM group mapping in Claude Enterprise, map a few today, save, and finish the rest next week?**

Don't save a partial mapping. When enabling group mapping for SCIM in a Claude Enterprise organization, finish assigning all groups before saving, because any member not included in a role group mapping is removed from the organization. People covered only by next week's groups would be removed.

Seat tiers follow the same rule: if you enable seat tier mapping, any member not in a seat tier group mapping is also removed. Saving a mapping change brings up a preview of how many members will be added, removed or modified. Cancel the sync if the removals are unexpected.